**Briefing: Memory for Claude Managed Agents enters public beta**

*What was announced.* On April 23, 2026, Anthropic posted an entry to its claude.com changelog titled "Memory is now available on Claude Managed Agents." The entry carried a Beta label, listed the feature as Memory, and gave the account type as API. It stated that memory for Claude Managed Agents was available in public beta.

*What the feature does.* An agent built on Claude Managed Agents does its work in sessions. With memory, the agent can keep what it learns in one session and use it in the next one. Anthropic described the benefit as agents carrying their learning forward "instead of starting from zero each time." The changelog entry illustrated this with a Managed Agents session in the Console in which the agent reads a team note from memory.

*How it works.* According to the announcement, memory mounts onto a filesystem. Claude reaches it through tools it already has for agentic work, namely bash and code execution, and it uses those same tools both to read from memory and to write to it.

*Status to keep in mind.* The April 23, 2026 announcement described a public beta release, and the account type it named was API.